**To show users what Claude changed in a config file, do I have to snapshot it before and after and compute the diff myself?**

Not for edits made with the text editor in Claude's code execution tool. A `str_replace` edit returns a `text_editor_code_execution_str_replace_result`, and its `lines` field already presents the change in diff format. The result also includes `old_start`, `old_lines`, `new_start` and `new_lines`.

Here is the result of replacing `"debug": true` with `"debug": false` in `config.json`:

```json
{
  "type": "text_editor_code_execution_str_replace_result",
  "old_start": 3,
  "old_lines": 1,
  "new_start": 3,
  "new_lines": 1,
  "lines": ["-  \"debug\": true", "+  \"debug\": false"]
}
```

These fields belong to edits only. Viewing and creating files return other result types with different fields.